**Is `cosign verify` on the two tunnel images the whole check?**

It covers only part. A Claude Enterprise MCP tunnel release has three artifacts, the Helm chart included, and each needs a signature check (`cosign verify`) and a provenance check (`cosign verify-attestation --type slsaprovenance1`). Use cosign 3 or later, and fill in digests from the MCP tunnel releases page:

```bash
(
  set -- \
    --certificate-identity-regexp '^https://github\.com/anthropics/(mcp-gateway|tunnel)/\.github/workflows/publish\.yml@refs/heads/main$' \
    --certificate-oidc-issuer https://token.actions.githubusercontent.com
  for REF in \
    us-docker.pkg.dev/anthropic-public-registry/charts/tunnel@<chart-digest> \
    us-docker.pkg.dev/anthropic-public-registry/images/tunnel-gateway@<gateway-digest> \
    us-docker.pkg.dev/anthropic-public-registry/images/tunnel-client@<client-digest>
  do
    cosign verify "$@" "$REF" > /dev/null &&
      cosign verify-attestation --type slsaprovenance1 "$@" "$REF" > /dev/null &&
      echo "Verified $REF" || exit 1
  done
)
```

A passing release prints three `Verified` lines. With fewer, don't deploy it.